`error.details.error_code` sits inside the response body that the Admin API returns when it refuses a customer-owned storage request for Enterprise Frontier Safeguards (beta). How you get at the body depends on your tool. The `ant` CLI prints all of it. In the Anthropic SDKs, such as Python, TypeScript, and C#, the call fails with an error, and the text of that error holds the whole body. Read the field there to learn why the request was rejected.